**42 passes one time, 47 another, nothing changed**

The same model, effort and prompt passed as few as 42 and as many as 47 of 57 tasks over three runs. With swings that large, an accuracy-oriented prompt edit could reach 79.8% on its first two runs and then average 73.7% on three new ones, at which point it was undone. Both observations involve Claude Sonnet 5, starting at default effort, on the held-out half of tau2-bench retail. They illustrate the noise of a small evaluation set and come from Anthropic's second search with `hillclimb`, a Claude API skill command, on September 6, 2026.